A parent organization owner in Claude's centralized management can create Compliance API keys that work across every organization. This ability applies once the company enrolls with a Claude Enterprise organization, at which point the parent sits above its individual organizations. Under the same condition, admins of individual organizations can't turn a disabled key back on.